The 2026 State of AI Agents Report draws a conclusion about enterprise behavior from Anthropic's 2025 Economic Index: enterprises are delegating, not collaborating. In the report's reading, companies embed AI into their workflows as a workhorse, and not necessarily as a thought partner. The report says its own survey aligns with this, since 97% of respondents expected increased efficiency gains from their agentic deployments over the next 12 months.